An engineer at a translation service has two tickets open. One asks for enterprise safeguards for the firms that use the service. The other asks for an arrangement in which no data is retained. She has been working through a single list of rules and assuming it settles both.

These tickets have different starting points. The requirements for promptable and non-promptable offerings, the two classifications an offering can have, apply when a company offers Enterprise Frontier Safeguards (EFS) to its end customers, meaning its own customers. They cover who can be served with EFS, how many user profiles to create, and which organization to serve from.

Zero data retention (ZDR) begins elsewhere. For ZDR, the first step is to check which end customers are eligible. She should use the classification requirements for the EFS ticket and open the ZDR ticket with that eligibility check.